**Q: A colleague told me that if I contribute to the Amazon Bedrock edition of Anthropic's Prompt Engineering Interactive Tutorial, I'll be asked about the licensing of what I submit. Is that true, and where do I see how the project itself is licensed?**

Your colleague is right. The contributing guidelines for the Bedrock edition, in the anthropics/courses GitHub repository, state: "We will ask you to confirm the licensing of your contribution." Expect that request from the maintainers when you contribute. For the project's own licensing, the guidelines point to its LICENSE file. CONTRIBUTING.md links to that file and does not name the license itself, so LICENSE is the place to read the terms.